"What should I do besides write the code?" asks Priya, a bootcamp graduate in her first week on a logistics team. Her mentor points her to the stated philosophy of the Feature Development Plugin, which Anthropic keeps in its `claude-plugins-official` GitHub repository.

The plugin's README holds that building features requires more than just writing code, and it names four practices:

- **Understand the codebase** before making changes.
- **Ask questions** to clarify ambiguous requirements.
- **Design thoughtfully** before implementing.
- **Review for quality** after building.

Three of the four carry a timing: understanding comes ahead of changes, design precedes implementation, and review follows the build. Priya does not have to remember to schedule them herself, because the plugin embeds these practices in a structured workflow that runs automatically when she uses the `/feature-dev` command.